Faster engineering inside the organization and direct access to case information for litigants were the two goals an Indian legal-tech nonprofit pursued with Anthropic's tools. For the first it adopted Claude Code, and for the second it built a national WhatsApp helpline on the Claude API. The nonprofit is Adalat AI, profiled in an Anthropic customer case study.